**Q: I'd love a recommendation button in the bucket list app Claude made me. Would it just pull a random item from a preset list?**

It doesn't have to. Your app is an artifact, and artifacts can call Claude, so Claude can generate the recommendation on the fly instead of relying on static logic. Claude Academy's bucket list example uses this follow-up prompt:

```
Add a 'Surprise me with something new' button. When I tap it, have the app send my saved experiences to Claude and ask it to suggest one I haven't considered—something that fits the patterns in what I've chosen and show Claude's reasoning.
```

Tapping the button sends your saved items to Claude, which returns a new suggestion along with its reasoning.